**Getting a new signing secret for an organization webhook**

*Q: To replace a webhook's signing secret, I was planning to delete the endpoint and create it again. Is there a more direct way in the Anthropic TypeScript SDK?*

A: There is. The beta method `client.beta.organization.webhooks.regenerateSigningSecret` regenerates the signing secret of an organization webhook endpoint, identified by its ID:

```ts
const secret = await client.beta.organization.webhooks.regenerateSigningSecret(
  webhookEndpointID,
  { ...params },
);
```

This sends POST /v1/organizations/webhooks/{webhook_endpoint_id}/regenerate_signing_secret. The result is typed `BetaOrganizationWebhookEndpointSigningSecret`, not one of the endpoint types such as `BetaOrganizationWebhookEndpoint`. The method name is camelCase in TypeScript, while the URL segment uses underscores.